A data team at a retailer added its own plugin marketplace to Claude Code, and that marketplace relies on a small helper command. Since the company restricted automation to what IT deploys, team lead Wen has found that the helper never runs.

The helper is a marketplace `headersHelper` command. When managed settings set `allowManagedHooksOnly` to `true`, Claude Code blocks these commands. The block requires Claude Code v2.1.238 or later.

There are two ways past it. A marketplace that managed settings themselves declare is exempt, so IT can declare the team's marketplace there. Alternatively, IT can set `disableCommandPluginSources` explicitly to `false`; an unset key leaves the block in place.

```json
{
  "allowManagedHooksOnly": true,
  "disableCommandPluginSources": false
}
```

That second route is wider, because it also allows plugins with a `command` source in terminal sessions. Wen asks IT to declare the one marketplace.